The Product Hunt plugin in the Claude marketplace lists 18 tools. In the alphabetical order of the listing, they are `find_alternatives`, `find_investable_startups`, `get_categories`, `get_launch`, `get_launch_context`, `get_leaderboard`, `get_my_account`, `get_product_profile`, `get_products`, `list_my_launches`, `open_launch_editor`, `prepare_launch_asset`, `search_launches`, `semantic_product_search`, `start_launch`, `submit_feedback`, `submit_launch` and `update_launch`. The plugin is offered for exploring Product Hunt launch history and for creating and managing launches in Claude.